**Q: About to force-recreate `cma-server` after changing its memory limit. Anything to check first?**

Check three things before recreating the self-hosted Claude Managed Agents server container in a Docker Compose deployment.

First, timing: wait until sessions go idle and their sandboxes stop. Otherwise you can interrupt sessions or lose memories that haven't been saved.

Second, your shell: use a terminal in which no `ANTHROPIC_`, `CMA_`, `SSL_CERT_` or proxy variables are set.

Third, your Compose files: use the same `COMPOSE_FILE` value or the same `-f` options that started the stack.

With those in place, run:

```bash
docker compose up -d --force-recreate cma-server
```

Afterward, `docker compose ps cma-server` should show `healthy`.